# Worked example: reading a whole Notion page through the API

Suppose a Notion page tracks a project. It has a `relation` property holding 40 references and a body in which some blocks contain other blocks. According to the `notion-api` skill's reference in the notion plugin of `anthropics/claude-tag-plugins`, reading all of it takes three kinds of request against `https://api.notion.com/v1/`.

The first is `GET /pages/{id}`. It returns the page's metadata and properties but none of the body. If only some properties matter, the `filter_properties` query parameter can be repeated to select that subset.

The relation comes next. Forty references is past the threshold of 25, so the value has to be retrieved by itself:

```
GET /pages/{id}/properties/{property_id}
```

This endpoint returns a single property's value and is paginated. It is also needed for a `rich_text` or `title` value with more than 25 items, a `people` value with more than 25 entries, and the full results of a `rollup`.

The body is read as block children:

```
GET /blocks/{id}/children?page_size=100
```

Only direct children are listed, `page_size` cannot exceed 100, and `start_cursor` is the other parameter. Each returned block with `has_children: true` needs its own call to the same endpoint, recursively, until the nested content is collected.

Block text is an array of rich-text objects. For display, `plain_text` is the field to use, while `.text.content` together with `.annotations` gives the structure.

To add blocks afterwards, `PATCH /blocks/{id}/children` appends them to the end, at most 100, with body `{children: [...], after?: "BLOCK_ID"}`. Text written into them can use the minimal form `[{"text": {"content": "..."}}]`, because `type` defaults to `text` and annotations default to off.